An online marketplace wants to clean up product listings across twenty categories, a project spanning several days. The design has one coordinating agent that hands categories to helper agents working side by side, and the developer worries about the coordinator losing the style rules or losing touch with its helpers.

Claude Fable 5 improves on Claude Opus 4.8 in both respects. Its long-horizon autonomy lets it complete multiday, goal-directed runs with strong instruction retention across long, complex tasks. In delegation, it is significantly more dependable at dispatching and sustaining parallel subagents, the helper agents in this design. It also reliably manages ongoing communication with long-running subagents and with peer agents.

The developer can put Claude Fable 5 in the coordinator role and consider having the harness check on the run asynchronously instead of blocking.